Step nine on a call center's onboarding checklist reads "once the agent has joined Claude, add them to their team", and supervisors keep forgetting it. The step can go away, because a Claude Enterprise invite created through the Admin API can name the groups up front.

The optional `rbac_group_ids` field of `POST /v1/organizations/invites` takes a list of group IDs, each prefixed `rbac_group_`. The groups are assigned at the moment the person accepts the invitation. The onboarding app's Python code becomes:

```python
import anthropic

client = anthropic.Anthropic()

invite = client.organization.invites.create(
    email="newhire@example.com",
    role="managed",
    rbac_group_ids=["rbac_group_01UvWxYzAbCdEfGhIjKlMn"],
)
print(invite.id, invite.status)
```

A non-empty list requires the `write:rbac_groups` scope on the Enterprise Admin API key, on top of `write:members`. The IDs come from `GET /v1/organizations/rbac_groups`. Organizations that provision users automatically through JIT or SCIM cannot create invites this way.